**Which Zoom call returns which token**

A join token for local recording comes from `GET /meetings/{meetingId}/jointoken/local_recording`, and a join token for live streaming comes from the sibling path `GET /meetings/{meetingId}/jointoken/live_streaming`. The meeting's own token has no `jointoken` segment: it is fetched with `GET /meetings/{meetingId}/token`. In the Zoom Meetings API reference included in the Zoom plugin in anthropics/knowledge-work-plugins, these three requests carry the operation IDs `meetingLocalRecordingJoinToken`, `meetingLiveStreamingJoinToken` and `meetingToken`, in that order. Scopes are defined per operation, so the exact ones should be checked on the Zoom API Hub operation page.